**The cowork-mem skill**

`cowork-mem` is a skill in the Cowork Memory plugin, which is listed in the Claude marketplace. It provides persistent memory across Cowork sessions. Its description names two times to use it. The first is the start of every session, when it recalls what happened before. The second is throughout any session, when it saves important context such as decisions and file changes.